**Q: Since AI can run outreach and triage for my MVP, I assume I can take people out of feedback collection entirely?**

No. Anthropic's "The Founder's Playbook: Building an AI-Native Startup" says to keep a human in the collection loop for nuanced exploration of user feedback. Its example is a user who says, "this is great but I wish it could also...," which requires interpretation. Someone has to judge whether the request is a core need or a nice-to-have, whether it is specific to this customer or representative of a segment, and whether the missing feature is the real problem or something upstream in onboarding is. The guide's position is that no tool can answer those questions.